**Briefing: the Egnyte listing in the Claude marketplace**

The Claude marketplace has a listing named Egnyte at claude.com/marketplace/plugins/egnyte. Its tagline is "Securely search and analyze your Egnyte content," and the page carries an "Add to Claude" link. The listing lets users search and analyze their own Egnyte content with Claude.

What the listing offers is an MCP server. MCP stands for Model Context Protocol, and an MCP server exposes named tools that an AI agent can call. According to the listing, the Egnyte MCP server enables AI agents to securely search, retrieve, and analyze content stored in any Egnyte domain.

The listing also describes how the server is built and what it enforces. It says that the server wraps Egnyte's public APIs, and that it enforces three things:

- native permissions
- compliance rules
- audit logging

These statements about security and enforcement are the listing's own claims about the server.

The server offers 24 tools in total. Six of them concern finding and retrieving content. Two have search in their names: `search` and `advanced_search`. The other four are `fetch`, `get_file_content`, `list_filesystem_by_path` and `get_download_url`. The remaining 18 tools cover questions, summaries and agents, uploading and organizing content, and links and comments.